**Q: New to MCP here. Is there one list of everything being phased out, or must I read every revision's changelog?**

There is one list. SEP-2596 (Final, created 2026-04-17) defines the deprecated registry for the Model Context Protocol specification, a single page at `docs/specification/draft/deprecated.mdx` that lists every feature currently in the Deprecated state. It exists so that implementers need not rebuild that picture from entries spread across revision changelogs.

Each row gives five things: the feature, its deprecation SEP, the revision in which it became Deprecated, the documented migration path, and its earliest removal (the first revision in which it is eligible to be removed). The registry is a derived view; the per-feature notices and changelog entries are the normative records.